"I set it up, I can see it at the bottom of my phone, and I'm not sure how to start it," a nursing student named Aiko tells her roommate. She had put a Claude shortcut on the screen her iPhone shows before unlocking, hoping to look up study terms faster on the bus, and she has only been giving it a quick poke.

The gesture for the Lock Screen shortcut of Claude for iOS is a tap and hold. After the item named "Open Claude" has been added to one of the two bottom circular slots and the change confirmed with "Done" in the top right corner, Aiko taps the shortcut and keeps her finger on it to open Claude for iOS from the Lock Screen. The feature is available on iOS 18 and above.